**Exercises with answers: network rules for Claude Enterprise MCP tunnels**

The tunnel client, `tunnel-client`, is the part of the tunnel stack that connects to `elm.relay.anthropic.com` and `maple.relay.anthropic.com`.

**1. A firewall can match addresses but not names. What rule covers the connections to Anthropic?**
Allow outbound TCP 443 to the ranges that Anthropic's IP addresses page lists as inbound. The other ways of filtering are by hostname (allow the ones your deployment uses), by wildcard, and through a forward proxy.

**2. Firewall changes at one company take weeks. How can it avoid a change when a relay hostname is added?**
Allow `*.relay.anthropic.com` in place of the two tunnel client hostnames. A team that lists exact names does get notice from Anthropic before a hostname is added, but it must then edit its rules.

**3. A host can reach `us-docker.pkg.dev` on 443 TCP and nothing else. Is it ready for cosign verification before an upgrade?**
No. cosign also needs 443 TCP to `tuf-repo-cdn.sigstore.dev`.

**4. An Owner edits the organization's Claude IP allowlist at 14:00 while a tunnel client is connected. When does the edit reach that client?**
At the client's next connection, which happens within 24 hours, and not at the moment of the edit.

**5. A TLS-intercepting forward proxy exempts both relay hostnames for every machine on the network. What should change?**
The hostnames are right and the scope is too wide. Apply the exemption only to the tunnel stack's egress addresses (where its outbound traffic leaves from), so that inspection and Tenant Restrictions, a network-level access control, still cover other machines.